**Q: Does key order in a JSON blob matter to Claude's prompt cache? The data means the same thing either way.**

It matters, because the Claude API derives the cache key from the exact bytes of the rendered prompt and pays no attention to meaning. Two serializations of one dictionary with the keys in a different order are two different prefixes, and everything after the first differing byte misses the cache without any warning.

In Python, the usual causes are `json.dumps(d)` called without `sort_keys=True` and loops over a `set`. Make both deterministic before the text enters the prefix:

```python
catalog_text = json.dumps(catalog, sort_keys=True)
tag_text = ", ".join(sorted(tag_set))
```

With sorted output, the same data renders to the same bytes on every request.